Near the end of a database migration, Claude Code has tried several fixes for a failing script, and Olu can see that it needs his input. He worries that he'll have to explain the whole project again from the start.

Claude Code does its best to troubleshoot before it considers an approved plan "finished", but at times the user needs to step in. Olu began this task in plan mode, where Claude can't edit files and instead explores the code and proposes a plan of action for approval. That start pays off here. After execution, the context of how the results were reached is available, and it helps guide Claude's next decisions.

Olu can point to the step of the plan where things went wrong and tell Claude what to do differently.